The Fourthwall plugin for Claude turns a logo or an image into real products, according to its Claude marketplace listing. The listing names t-shirts, hoodies, hats, mugs, stickers and plushies as examples. It does not treat that list as closed, adding "or whatever swag / apparel you can dream up" after the named items.